**`helm upgrade` for routine MCP tunnel changes**

`helm upgrade` applies routine configuration changes to a Claude Platform MCP tunnel (research preview) that was installed with Anthropic's Helm chart. Routes, replica count and NetworkPolicy settings are examples of such changes. Edit `values.yaml`, then run the command below, shown for chart version 2.1.0. Always include `--version`, so that the upgrade does not unexpectedly pull a newer chart.

```bash
helm upgrade mcp-tunnel \
  oci://us-docker.pkg.dev/anthropic-public-registry/charts/mcp-tunnel \
  --version 2.1.0 \
  -n mcp-tunnel \
  -f values.yaml
```